**Baseline: Opus 5.5, `medium`, no subagents. Smallest and largest gain from moving to Fable 5.2?**

From 3.9 to 8.2 points across the three effort levels tested, for 1.8 to 2.8 times the spend. The figures come from Anthropic's internal defect-search benchmark on Claude Managed Agents (130 planted defects in about 22 million tokens of Python, ten runs each, scored by mean F1, which balances precision and recall). Claude Opus 5.5 alone at `medium` scored 0.827 for $200 USD per run. Claude Fable 5.2 alone at `low` scored 0.866 for $357 USD, a lead of 3.9 points (95% interval 2.4 to 5.3) at 1.8 times the cost. At `high` it scored 0.909 for $563 USD, a lead of 8.2 points (6.8 to 9.6) at 2.8 times the cost. Claude Fable 5.2 was measured before its release.